The trigger in Anthropic's example Python loop for keep-tail compaction (beta, Claude API) compares conversation size with `COMPACT_AT_TOKENS`, a threshold meant to be set near the real input budget. Output tokens count because the reply is resent in the next request. The condition also demands more turns than `KEEP_TURNS`, the number kept verbatim, so something older always exists to summarize. `turn` counts from 1 through the list `QUESTIONS`.

```python
conversation_tokens = response.usage.input_tokens + response.usage.output_tokens
if conversation_tokens > COMPACT_AT_TOKENS and KEEP_TURNS < turn < len(QUESTIONS):
    split = -2 * KEEP_TURNS
```